**Runbook: cutting over live conversations to Claude Opus 5.6**

Use this procedure when Messages API conversations are still open on migration day and the new code changes something in them, such as a tool definition. Claude Opus 5.6 runs a prefix check on each thinking block sent back: the `system` prompt, `tools`, and messages ahead of it must match what came before, or the request returns a 400 error by default.

1. **Sort conversations by their model so far.** For Claude Opus 5.5, Claude Sonnet 5.5, and Claude Sonnet 5.6, thinking blocks from before the switch are checked. For Claude Opus 5, 4.8, 4.7, 4.6, 4.5, 4.1, and Claude Sonnet 5, an edit can fail only if the conversation already has blocks from a model with preserved thinking, such as Claude Opus 5.6.
2. **Move unedited conversations as they are.** Keep earlier turns unchanged across the model switch. This holds for conversations from Claude Sonnet 5.6 too, which shares the append-only rule.
3. **Pick a route where the check would fail.** Either let the conversation finish on its current model without the migration changes, or have the API drop the failing blocks.
4. **To drop blocks, change every remaining request of that conversation.** Send the header `anthropic-beta: thinking-binding-controls-2026-08-01`, and put `block_binding` inside `thinking`, beside any `display` setting:

```json
{
  "thinking": {
    "type": "adaptive",
    "block_binding": { "prefix_mismatch_behavior": "drop_block" }
  }
}
```

Requests sent this way succeed, but without the reasoning held in the dropped blocks. Dropping blocks can raise output tokens, so use `"drop_block"` as a stopgap and keep it out of the permanent configuration.